**"Answer directly without deliberating" worked great for us before. On Claude Fable 5.2 it still thinks. Do I need stronger wording?**

Change the effort level rather than the wording. Claude Fable 5.1 usually obeyed that kind of line, but on Claude Fable 5.2 adding it does not stop the model from thinking at `medium` effort or higher. The default on the Claude API is `high`, so a request at the default level falls in that range.

Delete such lines from your prompt and lower the effort level instead. Effort governs how much Claude Fable 5.2 thinks, how many tool calls it makes, how long a turn lasts, and how many tokens it consumes, so test the lower level against your own evals.